The Claude API is named the best surface for three skill use cases in Anthropic's "The Complete Guide to Building Skills for Claude." These are applications using skills programmatically, production deployments at scale, and automated pipelines and agent systems. The recommendation comes from a table in the guide titled "When to use skills via the API vs. Claude.ai."